**Moving someone between teams without re-entering a spend limit**

When an employee moves from one group to another in a usage-based Claude Enterprise organization, the old group's monthly cap stops applying and the new group's cap is inherited as soon as the membership changes. The switch happens automatically. It works this way because the cap is a group spend limit, which attaches to the group and follows whoever is in it. Any individual limit on that employee continues to override it.